**Conversation: two engineers scope a release-automation agent**

Dana and Ravi are planning an agent that uses the bash tool (`bash_20250124`), the Claude Platform tool with which Claude requests shell commands that their application executes.

**Dana:** The agent needs to install dependencies, run the build and tidy up old artifacts. Is that one tool or three?

**Ravi:** One. Those map to environment setup, development workflows and system automation, all standard bash tool uses. If we later crunch build logs with analysis scripts, that counts as data processing, which is the fourth typical use.

**Dana:** I'd like to try a Fable or Mythos model. Do they take the tool?

**Ravi:** They do. On the Fable side, it's `claude-fable-5-2`, `claude-fable-5-1` and `claude-fable-5`. For Mythos, it's `claude-mythos-5-2`, `claude-mythos-5-1`, `claude-mythos-5` and `claude-mythos-preview`.

**Dana:** We haven't chosen a provider. Is the tool in beta on any of them?

**Ravi:** No, its status is stable on each supported platform. That covers the Claude API, Microsoft Foundry, Claude Platform on AWS, Amazon Bedrock including bedrock-runtime, and Claude Models on Google Cloud, whether Anthropic managed or Google managed.

**Dana:** I want the planning sheet complete. What goes in the data retention row?

**Ravi:** Write that the bash tool is eligible for zero data retention, or ZDR, and add the caveat that restrictions apply to Covered Models. Note as well that it's a client-side tool, run in our environment.

**Dana:** So we supply the machine for the builds.

**Ravi:** Yes. Claude sends the command in a `tool_use` block, our bash session runs it, and we return the output in a `tool_result` block.